**What `sensitivityLabels` checks**

With `sensitivityLabels` (a list of Purview labels to block) set, the Microsoft 365 connector in Claude Desktop on 3P (third-party) checks files by extension, and email with its attachments by the email's label. Word, Excel, PowerPoint and PDF attachments are also checked by their own label, except .doc, .xls and .ppt. OneNote, Loop and Whiteboard items are refused. Unchecked items are new files, new email, calendar events, Teams messages, site pages, meeting transcripts, and files in a folder that is moved, copied or deleted. Search can show a blocked file's name or an email's headers until Microsoft indexes the label.